Luca owns a trattoria and has just added Jotform App Builder, a connector for building no-code apps in Claude. Facing an empty chat box, he is unsure how to phrase a request or how much detail to give.

The connector's Claude marketplace listing illustrates its uses with sample prompts. One for creating a new app matches his business: "Create a menu app for my restaurant with food categories, prices, and online ordering". It is a single sentence that states the type of app and the parts it should contain.

A second sample shows how to change an app that already exists: "Open my 'Employee Onboarding' app and add a welcome page, onboarding form, and resource section for new hires". That prompt identifies the app by name and then lists the additions. Luca can follow the same pattern when he later edits his menu app.